**Q: We're in-house. I believe ip-legal's invention screen won't make us set up matters first. True?**

True by default. In the `invention-intake` skill of Anthropic's ip-legal plugin (anthropics/claude-for-legal), matter workspaces are disabled by default for in-house users, and practice-level context is used. If they are enabled and no matter is active, the skill asks you to run `/ip-legal:matter-workspace switch <slug>` or say `practice-level`. With an active matter, it loads that matter's `matter.md` for context and overrides, and writes outputs here:

```
~/.claude/plugins/config/claude-for-legal/ip-legal/matters/<matter-slug>/
```

It does not read another matter's files unless `Cross-matter context` is `on`.